Someone reading the trace of `ant --debug beta:agents list` may notice a beta header that was never typed on the command line. It comes from the `ant` CLI itself: agents are a beta resource of the Claude API, and commands under the `beta:` prefix carry the matching beta header without being asked. Overriding that default is the only reason to use `--beta <header>`. The header that `ant` supplies for agents in this trace is `Anthropic-Beta: managed-agents-2026-04-01`.